Mei runs long code migrations as workflows in local Code sessions in Claude Desktop. Her habit was to watch her Claude plan's usage, and on heavy days she set a phone alarm so that she could check on the job once her allowance came back.

Claude Desktop v5.11492.5 (2026-11-13) removed the need for the alarm in most of her cases. It changed workflows in local Code sessions so that they pause at the Claude plan's usage limit and continue after the limit resets. Two conditions must both hold: the reset is within a day, and the setting "Auto-continue when limits reset" is on.

Mei turns on "Auto-continue when limits reset" before she starts the workflow. The pause and continue behavior doesn't cover a reset that is more than a day away, and the change was made for local sessions.